The final report produced by Task 5 (Report Assembly) of the initiating-coverage skill is specified as a professional DOCX file with clickable hyperlinks. Its length is 30-50 pages, with a minimum of 30, and its word count is 10,000-15,000, with a minimum of 10,000. It embeds 25-35 charts and includes 12-20 comprehensive tables. The skill, which creates equity research initiation reports, is part of Anthropic's anthropics/financial-services repository.